Every morning, a travel-booking company's reconciliation job reports that all security sign-offs vanished for one subsidiary. The logs show that the call for that subsidiary returned a 404.

In the Compliance API, the Security posture endpoint returns a 404 on every run for an organization that it does not serve. For the daily check of stored attestation activities against current results, that organization is simply not read on the run. The same applies when calls still fail after retries, for example after 429 responses. A failed call is not a change, so the job should skip the comparison there.

The job should pace its calls and keep a list of organizations that return a 200. For each one, it saves the `evaluated_at` of the first 200 response, which marks the first run for that organization.